**I've gone through the connector table for Anthropic's legal plugin, and it looks as if nothing is included for CLM or CRM. Am I reading it properly?**

You are. The Legal Productivity Plugin in Anthropic's knowledge-work-plugins repository includes no MCP server for those two categories, which its files write as the placeholders `~~CLM` and `~~CRM`. It does name products as options. For CLM, the listed options are Ironclad and Agiloft. For CRM, they are Salesforce and HubSpot. The other seven connector categories of the plugin each come with at least one included server, so CLM and CRM are the only two where the included column is empty.